`helm install cma-server` deploys the self-hosted Claude Managed Agents server on Kubernetes from the chart in the release archive. As part of the install, the environment `default` is created, and its key is written to the Secret `cma-environment` in namespace `cma`. Run the install from the archive's top directory, then read the job log:

```bash
helm install cma-server kubernetes/server/chart --namespace cma-server -f cma-server-values.yaml --wait
kubectl -n cma-server logs job/cma-server-environment-default
```

The log is a single line beginning with `filled Secret cma/cma-environment`.